Before committing sprint time, a solutions architect at a regional bank asks whether his team really needs a custom ingestion process for Zoom Virtual Agent, or whether pointing Zoom at the help website would do.

The Virtual Agent Knowledge Base Sync Pipeline use case, part of the partner-built Zoom plugin in anthropics/knowledge-work-plugins, lists three situations where it applies. The first is that the source-of-truth knowledge base, the authoritative copy of the content, sits in another content management system (CMS). The second is that web sync alone is not enough for the structure of the content. The third is a need for repeatable ingestion and update automation. The architect can check his project against each one. His articles are authored in a separate CMS and change often enough that he wants updates automated, so the first and third conditions describe his case.